A file check and a prompt check, both part of Inference hooks, show an organization's AI security server different things. The file check (beta, Claude Enterprise) handles covered file uploads on claude.ai. Pasted text, voice text, and plain text or code files that the app reads itself are sent with the message and get no file check; a prompt check alone can see them. For that reason, **Check prompts and tool calls** should stay on next to **Check files**. Of a long text, the prompt check might see only part, or nothing.